For engineers with years of experience who are adjusting to AI coding tools, one piece of advice runs: "focus on the types of problems that you're able to solve," then "give it a shot and find a way that you can use those tools in the way that you like." It came with the caveat that the shift is always personal and that different people will have to make it in different ways. The speaker was Spotify Chief Architect and VP of Engineering Niklas Gustavsson, answering Anthropic's Boris Cherny in Office Hours.